After a session of dragging outliers on a regression canvas that Claude built in her Claude.ai chat, a junior data analyst feels that the idea has landed. She now sees why one bad point moves the whole fit. She is about to close the tab, though she is not sure what she should study next.

One further step is available in the same conversation: she can ask Claude to write up what she now understands. The interactive visual surfaced one gap, the one between computing the fit and sensing how it moves, and putting the result in words often surfaces the next gap. She might tell Claude what she noticed while dragging and ask for a written account of it. Any part of the write-up that she cannot follow gives her something to ask about next.